**Who accounts for the most Claude Code spend?**

Answering this takes a report narrowed to one product and broken out by person. The beta Usage and Cost Analytics API handles both steps in a single cost request: a product filter, `products[]=claude_code`, and a grouping by actor (the identity that made the request), `group_by[]=actor`. Send them to the cost endpoint with the `anthropic-beta: analytics-usage-cost-2026-08-24` and `anthropic-version` headers. Grouping by actor can also yield rows for non-user identities and an `actor: null` row for unattributed usage.

```
GET /v1/organizations/analytics/cost?starting_at=2026-10-01T00:00:00Z&ending_at=2026-11-01T00:00:00Z&products[]=claude_code&group_by[]=actor
```